The Replay Theater mod, a Claude Code plugin for reviewing the last turn's file edits, announces a replay with a one-line hint. When a turn that edited files ends, the hint appears above the Claude Code prompt. It gives the number of edits and includes a Replay button. After a turn with five edits it reads:

```text
▶ Replay: 5 edits (press r)  [ Replay ]
```